**Q: Security review question: our Anthropic federation rule leaves `match.audience` unset. I believe the token's audience still gets checked anyway. True?**

True. When `match.audience` is omitted, the `aud` claim of the JWT (JSON Web Token) must still equal Anthropic's expected audience for the issuer. Leaving the field out keeps that default check in place.

Setting `match.audience` overrides the default. The value is then an exact match against the JWT's `aud` claim, and if `aud` is an array, a match on any element counts. The field belongs to the `match` block, the set of conditions a verified JWT must satisfy for the federation rule to apply. It appears as a read-only string on the `anthropic_federation_rule` data source in the Anthropic Terraform provider.